Soil researchers at an agricultural seed company have begun working in the Claude Science desktop app, and the lab's knowledge archive shows their conversations under "unknown product." The developer's allowlist of labels was written when staff used only Cowork and Claude Code.

The Compliance API already covers the app. Claude Science running on the user's machine is returned by the local session endpoints at `/v1/compliance/apps/sessions/local`, the family for sessions on users' machines. Responses identify it through the `product_surface` field, so the Python allowlist gains one entry:

```python
KNOWN_SURFACES = {"cowork", "claude_code", "claude_science"}
```

Coverage for `claude_science` is in beta, while the other two are stable. The endpoints serve Claude Enterprise organizations only, and an organization with HIPAA readiness enabled receives no Claude Science sessions, because its local endpoints return only Cowork and Claude Code.